**`updated_at`: two exceptions on Claude Tag channels**

`updated_at`, a Slack channel's last-changed time in the Claude Tag API (beta, Claude Enterprise organizations only), can hold still through two kinds of change. First, attaching a Claude Tag Bundle to the channel or detaching it doesn't shift the value by itself, so follow attachments by checking where the Bundle is attached. Second, the value might stay put when a person alters the reply mode of a channel shared across workspaces of a Slack Enterprise Grid.